**How `SubscribeToUser()` handles the subscription result**

`SubscribeToUser()`, a `VideoCanvasManager` method in the Zoom plugin's Windows Video SDK example, branches on what `subscribeWithView` returns. Only a successful call puts the remote user's canvas into `m_userCanvases`, the map from user to canvas. A failed call is logged with its error code, the window just created is destroyed, and the user is erased from `m_userWindows`.

```cpp
if (err == ZoomVideoSDKErrors_Success) {
    m_userCanvases[user] = canvas;
    std::wcout << L"Subscribed to: " << user->getUserName() << std::endl;
} else {
    std::wcout << L"Subscribe failed for: " << user->getUserName() 
               << L" error: " << err << std::endl;
    // Cleanup on failure
    DestroyVideoWindow(hwnd);
    m_userWindows.erase(user);
}
```